**`allowedAdminConsoleOrgUUIDs` after a sign-in ends**

`allowedAdminConsoleOrgUUIDs` is the managed setting that lets a computer follow an organization's Enterprise Admin Console while developers keep API keys. It doesn't make a key a fallback once a developer's sign-in to the organization ends. At that point Claude Code doesn't start, even with a key, until the developer takes one of the steps for an ended sign-in.